No fingerprint is kept for a Claude API request that never asked for one. A fingerprint is the stored record that the following request gets compared against, so a developer who wants to trace a prompt cache miss on turn 8 needs turn 7 to have opted in as well. Opting in means including the `diagnostics` object in the request. Sending it with all turns, starting from the first, is the way to use cache diagnostics.